**Command Sequence scenario**

Command Sequence is the second integration scenario in the command-development skill's testing-strategies reference (plugin-dev plugin). It tests a workflow made of several Claude Code slash commands that share a state file. The first command should create the file, the second should read it and carry out its step, and the last should clean it up.

```bash
# Setup: Multi-command workflow
> /workflow-init
# Verify: State file created

> /workflow-step2
# Verify: State file read, step 2 executes

> /workflow-complete
# Verify: State file cleaned up
```